**Does a Python MCP server need extra packages for HTTP calls and schemas?**

A Model Context Protocol (MCP) server that calls an outside API such as `https://api.weather.gov` needs an HTTP client, and one that describes its returned data needs a schema library. Nothing further has to be installed for either purpose after `uv add "mcp[cli]"`, because the Python MCP SDK (2.4.0 or higher) already depends on suitable libraries. For schemas it uses `pydantic`, and the HTTP client it pulls in is `httpx2`.